Claude Desktop on third-party (3P) 20.10192.0 or later replaces a model that has left the configured list for any chat, task, scheduled task, project, or Code session using it. The replacement belongs to the same family, such as Opus, and is the same version or newer: the entry marked `isFamilyDefault`, otherwise the newest. The default model takes over when no such model is listed or when `alwaysStartWithDefaultModel` is `true`. One exception arrived in 20.24353.0: a project chat's thread first tries the model saved in the project's settings, even with `alwaysStartWithDefaultModel` set to `true`.